**`mcpPersistentAlwaysAllowEnabled` and live artifacts**

`mcpPersistentAlwaysAllowEnabled` affects MCP tool approvals in live artifacts. Claude Desktop v7.37095.0 (2026-11-24) changed live artifacts in third-party (3P) deployments to ask for approval at each MCP tool call when this setting is `false`. The exception needs two things: the organization provides the server, through `managedMcpServers` or an organization plugin, and it sets the tool to `allow`.